# Checklist: reading the result of `claude plugin` commands in automation

Before merging a script that calls Claude Code's `claude plugin` shell commands, check these points.

- [ ] **The script branches on the exit code.** All subcommands return `0` for success and `1` for failure.
- [ ] **Extra codes are handled where they exist.** `claude plugin validate` uses `2` for an unexpected error, and `claude plugin eval` defines further codes, so testing only for `1` misses cases.
- [ ] **Success text isn't copied from a terminal session.** In a terminal, a success line drops `Successfully` and reads like `Installed plugin:`. Once stdout or stderr is not a terminal, the word stays, as in `Successfully installed plugin: formatter@my-marketplace (scope: project)`.
- [ ] **Installs that need parsing use `--json`.** With this flag, `claude plugin install` prints a single JSON object as the final stdout line in place of the human-readable message. Only that last line should be parsed.
- [ ] **A refused `init` is treated as having written nothing.** When `claude plugin init` can't scaffold safely, it exits `1` without writing and names the reason. Typical reasons are an unknown `--with` value, an existing scaffold without `--force`, and managed settings that omit `skills-dir` from the marketplace allowlist or name it in a blocklist. The last case prints `Plugins from ~/.claude/skills/ are blocked by your organization's managed settings`.

A minimal pattern that follows the list:

```bash
if out=$(claude plugin install formatter@my-marketplace --scope project --json); then
  echo "$out" | tail -n 1
else
  echo "install failed" >&2
  exit 1
fi
```